A bad-fact section is section III of the outline template in `/deposition-prep`, a skill in the litigation-legal plugin of Anthropic's claude-for-legal repository. It repeats the structure of a good-fact section (goal, documents, questions) with a different goal: getting the witness's explanation of the bad fact on the deposing side's terms before the witness is prepped for trial.

```markdown
## III. [Bad fact topic]

**Goal:** Get the witness's explanation of [bad fact] on our terms before they're prepped for trial.

[Same structure]
```